A Java backend for a patent-summary product attaches each client's own encryption key during setup. For one manufacturer the attach step fails with `key_profile_mismatch`, and the developer finds that the key record was created with no customer named on it.

This happens under Enterprise Frontier Safeguards (EFS), which the vendor offers to its customers on Claude Platform. The field to inspect on the external key is `user_profile_id`, which the Java SDK spells `userProfileId`. PHP uses `userProfileID`, and C# and Go use `UserProfileID`.

The vendor can delete the external key and add the customer's key again when two conditions both hold. The ID must be wrong or missing, as it is here, and no workspace can be using the key. The developer confirms the second condition before deleting anything.